**Q: Zoom Scheduler availability: which scope for which call?**

Five endpoints are listed, each with its own granular OAuth scope. The Zoom plugin in Anthropic's knowledge-work-plugins repository maps them as follows:

| Endpoint | Scope |
|---|---|
| Get availability | `scheduler:read:availability` |
| List availability | `scheduler:read:list_availability` |
| Insert availability | `scheduler:write:availability` |
| Patch availability | `scheduler:update:availability` |
| Delete availability | `scheduler:delete:availability` |

All five are also available with an `:admin` suffix, for example `scheduler:update:availability:admin`. Inserting corresponds to the `write` verb and patching corresponds to `update`. Getting and listing are both reads, yet they use different resource names, `availability` and `list_availability`, so an app that does both has two read scopes to consider.